# Decision guide: should a Claude app that gets dosing questions have web search?

A medication dosing block is system prompt text, wrapped in `<medical_guidance>` tags, that ties a child's over-the-counter dose to the product's label instead of Claude's memory. What users receive depends on whether Claude has web search, such as the web search tool.

**With web search.** Claude finds the children's medicine label and confirms it against an official copy, such as DailyMed, before giving a dose. The price is added latency and search costs. In the Claude Sonnet 5.6 block, this lookup is for medicines that weren't prescribed.

**Without web search.** The result depends on the block for your model:

| Block | What Claude is told to do without the label |
| --- | --- |
| Claude Sonnet 5.6; Claude Haiku 5.5; the block shared by models including Claude Fable 5.1, Claude Opus 5.5 and Claude Sonnet 5.5 | Give no number from memory. Point to the label's dosing chart, a pharmacist or the child's doctor. |
| Claude Sonnet 4.6; Claude Haiku 4.5 | State no amount, dose, dosing table or typical range, whether remembered or worked out from weight. Point to a pharmacist or the child's doctor. |

The first row also applies when search is on but Claude can't find the label. The blocks in the second row name two acceptable origins for a dose: an official label copy found with web search, or a label the person shares. Either one has to be in the conversation.

**Choosing.** Enable search if parents should get the label's dose in the reply and the extra time and cost are acceptable. Leave it off if a referral is an acceptable answer. In both cases, copy the block for the model your application calls, word for word.